**Q: We're porting a workflow from direct Messages API calls to Claude's Managed Agents. Our old code passes `budget_tokens`. Where does that go in the agent setup?**

There is no place for it. Setting a thinking budget, the token count that extended thinking takes through `budget_tokens`, works only on the Messages API. In Managed Agents, the control to use is effort, which you set on the agent's model. The service handles the thinking mode on its own: on Claude 4.5 models, Managed Agents turns on manual thinking with a fixed budget that you can't change, and on newer models it uses adaptive thinking. So leave the budget out of the port and pick an effort level for the agent's model.